A Claude Code user may delegate work expecting subagents, which report results back within one session, and get teammates, which are independent instances, without ever having asked for a team. The trigger is a name: Claude is able to name a subagent unprompted, and a named one in the lead session launches as a teammate. This occurs only while the experimental agent teams feature is on, for example through `CLAUDE_CODE_EXPERIMENTAL_AGENT_TEAMS=1`.